**Why two cloud accounts may see different prefix check results**

Two teams send Claude Haiku 5.5 the same request, with `prefix_mismatch_behavior` unset and thinking blocks that follow an edited message. The team whose first Claude use on the platform came on or after August 31, 2026 gets a 400 error. For the team that started before then, either an error or no error is possible. The date rule also covers Claude Sonnet 5.5, Claude Opus 5.5, and Claude Fable 5.1. It applies to AWS accounts on Amazon Bedrock and to projects on Claude Models on Google Cloud (Google managed).